**The Science Exit Ticket in k12-lesson-plan-creation**

An exit ticket is a short task that closes a lesson and shows what students took from it. The `k12-lesson-plan-creation` skill, one of the agent skills in Anthropic's GitHub repository anthropics/k12-teacher-skills, sets rules for the science version in its reference file `references/science.md`. The ticket is the last phase of the Lesson Sequence, and it is pulled into the plan with `from_shared:exit_ticket` under that phase's header.

The ticket consists of one item, and that item draws on all three dimensions of science learning. Students must apply the day's Disciplinary Core Idea (DCI), which is the content idea the lesson teaches. They do so by using a Science and Engineering Practice (SEP) together with the lesson's Crosscutting Concept (CCC).

The form of the item changes with the age of the students. In kindergarten through grade 2, it is a drawing or an oral prompt. Grades 3–5 receive a new small phenomenon, which must differ from the one they investigated in class, and they explain it with what they figured out that day. From grade 6 through grade 12, students go back to the quick-write they produced at the opening of the lesson and self-assess what evidence changed their thinking.

Responses are then sorted into three buckets, named "Got it", "Almost there" and "Needs re-teaching".